**I'd love my own color scheme in Claude Code, but hand-writing JSON isn't my idea of fun. Is there a way to build one visually?**

Yes, Claude Code has an interactive theme editor. Run `/theme` and select **New custom theme…**, which sits at the end of the list. You give the theme a name first, then pick the individual color tokens you want to override. A color token is a named color slot in the interface, such as `error` for error text or `success` for success text. The editor shows the tokens with a live preview, so you can see the effect as you go.

To change the theme later, open `/theme` again, highlight your custom theme, and press `Ctrl+E` to edit it.